**`inline-tools-2026-09-15` and `tool_addition`**

`inline-tools-2026-09-15` is the beta header that a Claude API request needs in order to send a `tool_addition` block. That block holds a tool definition, either for a new tool or as a changed version of an existing one, and it travels inside a mid-conversation system message (`{"role": "system"}`). The top-level `tools` array stays as first sent, which is how the prompt cache is kept. The model must support mid-conversation system messages, the platform must accept the header, and certain cases still produce a cache miss.